The Cortellis Regulatory Intelligence connector from Insira is designed for life sciences and regulatory teams. In the words of its Claude marketplace listing, it "delivers fast, transparent, and compliant insights". The listing adds that these insights help users accelerate research, cut down on manual effort, and make better-informed decisions.